**Q: I want my Managed Agents session to work on an open-source GitHub repo. I assumed every mounted repository needs a token. Do I really have to create one just for public code? I'm on Java.**

Not for a public repository. Anthropic Java SDK 2.62.0 (2026-09-10) added support for mounting public GitHub repositories in Managed Agents sessions without an `authorization_token`. The change was stated for public repositories only, so don't read it as covering private ones.

The same release added auto mode tool permissions for Managed Agents. If your project is on a Java SDK version older than 2.62.0, upgrading to it or a later version brings in SDK support for both token-free public mounts and auto mode permissions.